Custom verifiers, meaning ones you maintain yourself in place of `axt-verify`, face a deadline of February 5, 2027, on the Access Transparency transparency log (beta, Compliance API). Make any needed changes before then so that two things hold. First, a checkpoint (the log's signed commitment to its entries) with more than one signature line is accepted. Second, a key whose `algorithm` the verifier does not support is skipped, and the skip happens before its `verifier_key` is parsed.